A user might first ask for a short story and later refine the request or shift the goal. A summary that replaces the chat history should hold the first request, the refinements, and the path by which the goal evolved, with the key requirements in the user's own quoted words. In the session memory prompt from the Claude Cookbook (recipe "Session memory compaction", written for the Anthropic Python SDK), Claude is told to put this material under the heading User Intent.